**The one case where the record can be fixed without asking support**

Only a cluster on which step 4 of the `v1beta1` move re-stored every Agent Sandbox object, while running 1.36.3-gke.1767000 or a later 1.36 version, is exempt from asking Google Cloud support first. The caution exists because the repair could make a whole resource type unreadable. It applies to self-hosted Claude Managed Agents on GKE clusters that upgraded too soon and list both APIs. The repair is step 5, run on the `sandboxes`, `sandboxclaims`, `sandboxtemplates`, and `sandboxwarmpools` CRDs, for example:

```bash
kubectl patch crd sandboxclaims.extensions.agents.x-k8s.io --subresource=status \
  --type=merge -p '{"status":{"storedVersions":["v1beta1"]}}'
```

List API versions until `v1alpha1` disappears, and continue with the `v1beta1`-only fix.